**Establishing the voice for a multi-segment video**

Before later segments can match a voice, one clip has to create it. The QuickDesign skill's voice-continuity workflow does this with a standard generation: put the spoken script in the prompt as quoted speech, keep `--generate-audio` at its default setting of on, and let Seedance 2.0 R2V (reference-to-video) generate native audio along with the video. That clip is segment 1, and its audio becomes the voice reference for the segments that follow.